**Smooth weighted round-robin in MCP Inspector load scenarios**

Smooth weighted round-robin is how the MCP Inspector picks the next step in a `--load-scenario` run, where each step has a `weight`. It makes the mix exact and not random. With weights `7:2:1`, every 10 calls started contain exactly 7 of the first step, 2 of the second and 1 of the third, interleaved. Because of this, two runs of the same scenario can be compared.